Before the monthly board meeting, the treasurer of a charity on Claude Enterprise wants a plain text list: each staff member, what they have spent on Claude so far this month, and their ceiling. A volunteer developer has Python and twenty minutes.

The Spend Limits API provides this in one listing. With an Enterprise Admin API key holding `read:spend_limits` in the `ANTHROPIC_API_KEY` environment variable:

```python
client = anthropic.Anthropic()

effective_limits = client.beta.organization.spend_limits.effective.list(limit=20)

for effective_limit in effective_limits:
    scope = effective_limit.scope
    if scope.type == "user":
        amount = effective_limit.amount or "unlimited"
        print(f"{scope.user_id}: {effective_limit.period_to_date_spend} of {amount}")
```

The script checks `scope.type == "user"` before reading `scope.user_id`. A null `amount` means no limit, so it prints as "unlimited". The SDK pages automatically, and `limit=20` is only the page size. Amounts are strings in minor currency units, so `"50000"` is $500.00 USD.